**Q: What extra options should I pass when opening a workbook in openpyxl so that macros and mixed text formatting don't vanish?**

Anthropic's xlsx skill names one `load_workbook` argument for each problem. An `.xlsm` file loses its macros unless you pass `keep_vba=True`. Cell text that is only partly bold or italic is flattened unless you pass `rich_text=True`.

```python
load_workbook('book.xlsm', keep_vba=True)
load_workbook('book.xlsx', rich_text=True)
```

The second option changes what you get back. When the file is loaded with `rich_text=True`, the `.value` of such a partly formatted cell is a `CellRichText` rather than a `str`.